**`ToParam` and `toParam()`, plus other unchanged helpers (Claude API, Go v2 and Java v3)**

`ToParam` on Go's `Message` and `BetaMessage`, and `Message.toParam()` in Java, work as they did before `MessageParam` became a union of role types. Several other helpers are also untouched.

* Go v2: `NewUserMessage`, `NewAssistantMessage`, and `NewBetaUserMessage`.
* Java v3: `addUserMessage`, `addAssistantMessage`, and `addSystemMessage` when given a `String`; `addMessage` when given a `Message` or a `MessageParam`; and `role()` when reading a message.

Calls to any of these can stay as written during the upgrade to API version `2026-10-21`.